The top 5-7 most important findings, set out as bullet points, ranked by significance and each one actionable: this is what the Key Insights part of a research summary has to contain in the research-agent demo. Claude receives that requirement from the demo's `/summarize` slash command, found in Anthropic's GitHub repository anthropics/claude-agent-sdk-demos.